**Timeouts and retries in the Claude API PHP SDK**

The PHP client for the Claude API, `Anthropic\Client`, keeps its network settings in one place. Its constructor accepts neither a `timeout:` nor a `maxRetries:` argument. Both belong in the `requestOptions:` array, which can be given once to `new Client()` or passed per request to `create()` and the other methods. When `maxRetries` is left out, its value is 2.

The `'timeout'` option needs care. The SDK does not enforce it, so setting it and nothing else changes nothing. The limit that works is the one configured on the HTTP client, which is handed to the SDK through the `'transporter'` option. With Guzzle, the value is in seconds:

```php
use Anthropic\Client;
use GuzzleHttp\Client as GuzzleClient;

$client = new Client(requestOptions: [
    'transporter' => new GuzzleClient(['timeout' => 5.0]),  // seconds
    'maxRetries' => 2,  // the default
]);
```

This timeout applies to each attempt, and an attempt that times out is tried again. The total elapsed time can therefore reach the timeout multiplied by (`maxRetries` + 1), with backoff, the pause between attempts, added on top. For the client above, that is three attempts of 5 seconds, or 15 seconds plus backoff. After the last attempt times out, the call throws `Anthropic\Core\Exceptions\APIConnectionException`.

Streaming gives the same number a narrower meaning. On `createStream()`, the timeout covers only the wait for the response to begin. A stream that starts and then stalls is limited by a second Guzzle setting, `'read_timeout'`, and the error it produces is raised by the HTTP client rather than by the SDK.